The Claude bill at a small research lab went up last month, and the operations lead wants to know where the increase came from. Was it one project, one model, one person, or an automated job?

Anthropic's Usage and Cost Analytics API, available in beta, can break the numbers down along those lines. It filters and groups token usage and cost by model, by workspace, by API key, or by the user or service account behind each request. One condition applies: filtering and grouping by API key works for Claude Console organizations only. If the lab runs on Claude Console, she can use all four dimensions. On Claude Enterprise she would work with model, workspace, and user or service account. Each request needs the `analytics-usage-cost-2026-08-24` header.